**Q: How does the Claude Code iMessage plugin actually get at my messages? And can it see texts from before I started it?**

It can. The iMessage plugin for Claude Code reads `~/Library/Messages/chat.db` directly, and it uses that file for three things: history, search and detecting new messages. History and search run as direct SQLite queries against the database, so they cover your full message history rather than only what arrived since the plugin's server started. Sending takes a different route: outbound messages go through AppleScript to Messages.app. In short, reads come from the `chat.db` file and sends go through the Messages application.